Claude in Microsoft Foundry comes in a hosted on Azure offering and an Anthropic-hosted one, and Anthropic said it aims over time to have feature and model parity between them. At general availability, the hosted on Anthropic option was the one Anthropic recommended for the full set of API features or for models not yet on Azure. Parity was stated as an aim.